Timing decides whether a question from an unattended Claude Fable 5 agent is harmless. Suggesting next steps once the task is finished causes no trouble. Seeking approval before carrying out work already discussed with the user halts the run, because no one watches in real time to reply to "Shall I…?" or "Want me to…?". The model can be told this directly, along with the rule that reversible actions flowing from the original request go ahead unasked. These points form the system reminder recommended for autonomous pipelines.